**Which `setup init` settings are mandatory for MCP tunnels? Trying to keep the invocation minimal.**

The Claude API base URL is always required, and it has no default. In the setup component for MCP tunnels on Claude Platform (research preview), you provide it with the `--api-url` flag, or the command reads it from the `API_URL` environment variable:

```bash
docker compose run --rm setup init --api-url <claude-api-base-url> --output dir:/path
```

`--output` appears here because it is also required unless the command runs in a Kubernetes pod. `--tunnel-id`, `--cert-duration` and `--token-version` can be omitted. The command additionally needs its Workload Identity Federation environment variables in order to authenticate.